Brief-section-drafter is the skill in Anthropic's claude-for-legal litigation-legal plugin that writes first drafts of brief sections. It does not file. In its list of things it does not do, the final entry reads "File anything. Ever." The skill's role ends at drafting, and its drafting notes say that a licensed attorney reviews, edits, and takes professional responsibility for the section before it goes on the docket.